Ingrid has ten minutes before a negotiation call. She needs to skim each disputed point and know what to do if the other side refuses.

The memo from the dpa-review skill, in the privacy-legal plugin of Anthropic's claude-for-legal repository, is laid out for both needs. Each core term of the Data Processing Agreement (DPA) uses a standard deviation-memo format with five parts: what the counterparty's DPA says, what the team's playbook says, the gap, the risk, and the proposed redline language. The skill tells Claude to keep each term to a short self-contained block so a reviewer can skim. For refusals, the memo has an "If they won't move" section. It gives each issue's fallback from the config CLAUDE.md, or escalation routing if no fallback exists.